On-call notes for a city bike-share support line have two blanks that Mei Chen must fill in: where to watch for changes to the experimental Claude API feature the service relies on, and whom to contact when live traffic breaks. Until now the team has learned of changes from forum chatter.

Each blank has a specific answer. Updates to beta features, the experimental capabilities enabled through the `anthropic-beta` header or the SDK's `betas` parameter, are published in the Claude Platform release notes. Help with production issues comes from support at https://support.claude.com/.

Watching the release notes matters because beta features may have breaking changes with notice, be deprecated or removed, have different rate limits or pricing, or be unavailable in some regions. Mei adds a recurring release-notes check to the runbook and lists the support address under production incidents.